Before a Monday budget meeting, an operations analyst wants a daily table of what each colleague's use of Claude in Slack cost during the first week of September 2026.

On a Claude Enterprise plan, one call to the beta cost endpoint of the Usage and Cost Analytics API requests it. This request returns one row per Slack user per day for Claude Tag, Claude's usage in Slack:

```bash
curl --globoff "https://api.anthropic.com/v1/organizations/analytics/cost?\
starting_at=2026-09-01T00:00:00Z&\
ending_at=2026-09-08T00:00:00Z&\
group_by[]=claude_tag_user_id&\
time_bucket_width=1d&\
products[]=claude-tag&\
limit=1000" \
  --header "anthropic-version: 2023-06-01" \
  --header "anthropic-beta: analytics-usage-cost-2026-08-24" \
  --header "x-api-key: $ANALYTICS_API_KEY"
```

The `starting_at` and `ending_at` values cover the week, `time_bucket_width=1d` makes the rows daily, and `products[]=claude-tag` keeps the report to Slack usage. `$ANALYTICS_API_KEY` holds a key with the `read:analytics` scope, which only the primary owner can create. If the response has `has_more` set to `true`, more rows remain, and the analyst repeats the call with `next_page` passed as `page`.